**Q: I'm always scrambling for numbers right before our weekly product sync. Is there a way to have Claude in Chrome run my metrics pull automatically ahead of time?**

Schedule it. In the Claude in Chrome extension panel, click the clock icon to set a schedule for the workflow. If you set the metrics pull to run on Monday morning, for example, Claude will have the summary ready before the weekly product sync. The workflow being scheduled is the same one you would run by hand: Claude navigates dashboards such as Amplitude and Mixpanel through your logged-in Chrome sessions, extracts the metrics you specified and compiles them into a summary.